A recipe-sharing app has screened comments with Claude for months. When the product manager asks what kinds of posts are being removed, the developer has no answer, because the code hides each flagged comment and discards everything else. A best practice for Claude content moderation in production is to analyze moderated content: track the types of content being flagged, so that trends and areas for improvement become visible.

The information is already available if the prompt sent through the Claude API asks for a JSON reply with a `categories` list of violated categories. The app can tally that list in Python, where `assessment` is the parsed reply:

```python
from collections import Counter

flag_counts = Counter()

if assessment["violation"]:
    flag_counts.update(assessment.get("categories", []))
```

If one category, such as `Specialized Advice`, began to dominate the tally, the team would know which part of its moderation deserves a closer look.